A teammate has rotated off Yusuf's project, and a new hire has joined it. The project already lives in Claude, but its locked original on the old design site still lists the former teammate and has an active link.

On Team and Enterprise plans, the owner of a moved project can still tighten access to its read-only copy in standalone Claude Design. Yusuf clicks "Share" in that copy, where he can remove people, lower their access, or turn off the link. This isn't available for design systems.

Adding someone happens elsewhere. To bring in the new hire, Yusuf shares the artifact in Claude, which is where work on the project continues. The sharing controls in the copy keep working until the standalone version closes on December 14, 2026.